A developer building a homework tutor streams Claude's answers into a chat bubble word by word. Once in a while an answer stops after two sentences, and the fragment stays on the student's screen as if it were complete. One possible cause is a streaming refusal. On Claude Platform, safety classifiers check a response while it streams and can stop it for a possible policy violation. The stream then ends as a refusal, and this can happen after the app has displayed part of the text.

The tutor's stream handler has two jobs: detect the refusal and discard the partial text. With the Messages API, detection means checking whether `stop_reason` is `"refusal"` when the stream ends. This behavior is always on for the Messages API, so the developer has nothing to enable.